The ICO (Information Commissioner's Office) and the FCA (Financial Conduct Authority) are UK regulators listed in the Regulatory Source Catalog for reg-feed-watcher, a skill in Anthropic's claude-for-legal regulatory-legal plugin. The ICO has multiple RSS feeds at `https://ico.org.uk/global/rss-feeds/`, with separate ones for news, enforcement actions and its blog. The FCA entry gives `https://www.fca.org.uk/news/rss.xml` but marks it "verify": email alerts are the supported channel, while RSS was offered historically. The catalog's URL check dates from May 2026.